A desktop administrator at an insurance broker sees a configuration warning on her third-party (3P) Claude Desktop deployment. Her profile contains `enduserAttribution`, the key she set to show the signed-in user's identity in the sidebar, account menu, and Code tab, and she has not edited it since it first shipped.

The cause is a spelling correction. Claude Desktop v1.25927.0 (2026-08-04) updated the key from `enduserAttribution` to `endUserAttribution`, with a capital U. That release still accepted the previous spelling but began recording a configuration warning for it. Her fix is to rename the key in her profile to `endUserAttribution`. If she delivered the key through the nested v2 bootstrap response instead, the same release also moved `endUserAttribution` under `workspace`, a breaking change.